Managing billing and business records through natural language is the stated purpose of one plugin in the Claude marketplace. It does this by connecting Claude to the workspace that a user keeps in BillingMart. The component that makes the connection is BillingMart's MCP server, listed under the name BillingMart.